If the Design canvas for a lesson can't be created, or can't be written to, the lesson's materials are produced as Word files instead. The switch covers every document in the lesson, and Claude is instructed to say nothing about a canvas. Anthropic's `k12-lesson-plan-creation` skill, in the anthropics/k12-teacher-skills repository, states this rule in `rendering/claude-artifact.md` and points to `rendering/docx.md` as the file for making the Word versions.